A chief engineer reviewing a lightweight arm design asks two questions before looking at any ranking. Did the search cover everything that was requested? And did an engineer agree to this set of variants before they were generated?

When options come from a variant manifest produced by the `design-space-explore` skill, the `trade-study-report` skill in Claude for Manufacturing surfaces both answers in Step 1, before any scoring. It reads two manifest-level signals.

A non-empty `requested_not_driving` means that part of the requested design space was never explored, and the skill tells Claude to say so. The value `variant_count_confirmed: false` means that the variant set itself was never confirmed with the engineer before generation, and the skill has Claude note that in the report.

If either applies to the arm study, the chief engineer reads the ranking with that limit stated.